"False positives erode trust and waste reviewer time" is the reason Anthropic's code-review plugin gives for a narrow definition of what to report. An agent that is not certain an issue is real should not flag it, and subjective suggestions, style or quality concerns, and input- or state-dependent problems are excluded. What remains are compile or parse failures such as missing imports or type errors, logic errors that give wrong results for any input, and unambiguous CLAUDE.md violations with a quotable rule. The `/code-review` command in anthropics/claude-plugins-official calls these high signal issues.